**I've been wiring up auth for years but I'm new to WorkOS, and I keep losing track of its terminology and dashboard settings. Does the WorkOS plugin in the Claude marketplace have something for that kind of question, or only for starting a project?**

It has one skill that addresses both. The `workos` skill in the WorkOS plugin is meant for use when you ask for a WorkOS docs URL, a WorkOS term, or a dashboard field. The examples that its description gives include the Sign-in endpoint and `initiate_login_uri`. The same skill says to start new AuthKit setups with this command:

```
npx workos@latest install
```

The skill's description notes that the command needs no WorkOS account.